**Three AWS routes to Claude, and I want search results in an agent**

*We're an AWS shop and have used Bedrock for ages. The next project passes `search_result` blocks to an agent in Managed Agents. Can we stay where we are?*

For that project, look at Claude Platform on AWS. It supports `search_result` blocks, the content type for handing Claude your own retrieved text with a source and title, in both the Messages API and Managed Agents, for all models. Amazon Bedrock and Amazon Bedrock (bedrock-runtime) list the feature only for the Messages API, also with all models. Staying on Bedrock therefore works if you build on the Messages API. With Managed Agents, remember that the blocks are accepted only in tool results and that `agent.message` events omit citations.